A developer building a bookkeeping app lets shop owners ask for a monthly summary spreadsheet. Claude replies that the workbook is ready, but the developer searches the response text and finds no spreadsheet to hand to the user.

The file exists, and it has to be fetched separately. Agent Skills are organized folders of instructions, scripts and resources that extend Claude, and in the Claude Messages API they run through the code execution tool. When a Skill creates an Excel, PowerPoint, PDF or Word document during code execution, the response carries a `file_id` for each file it made. The Files API is the required way to get the actual content.

With the Anthropic Python SDK, the bookkeeping app collects each `file_id` from the code-execution tool result blocks and passes it to the download call:

```python
file_content = client.files.download(file_id=file_id)
```

The app can then save the workbook locally or process it further.